**Q: Writing one script that invites new teammates to our Claude Console organization, pulls usage numbers, and then has Claude summarize them. One credential for all of it?**

That script does two different jobs, and the Claude API treats their credentials separately. Inviting members and reading usage count as managing an organization, which is handled with Admin API keys and tokens. Asking Claude for a summary counts as calling Claude, which uses CLI sign-in, Workload Identity Federation, App Attest, or a Developer API key, depending on where the code runs.

An Admin API key works with the APIs that manage and report on an organization, such as the Admin API and the Compliance API, and it can't call Claude. The summarizing step therefore needs one of the credentials for calling Claude.